**Worked example: onboarding a colleague to Claude for PowerPoint**

Priya leads a small marketing team, and her new colleague Tomas has to prepare a product launch presentation. He has never used Claude for PowerPoint and asks where to begin.

She first sends him to Claude Academy, where the tutorial "Building a PowerPoint with Claude" introduces the product in a 4-minute video. It walks through the basics, which are creating a new deck from a prompt, editing slide content, and keeping everything on-brand from the start.

After watching, Tomas asks how he is supposed to tell Claude what to make. Priya explains that the method is to describe the need. He writes a request along these lines: "I need a presentation introducing our new product to the sales team." Claude for PowerPoint generates slides in response, and it makes them match the team's brand guidelines.

Tomas had expected to draft everything first and deal with branding at the end. Priya points out that Claude for PowerPoint is meant to help with brand consistency from the beginning of the deck, so on-brand slides are the aim from his first request onward.

When another teammate later mentions "Claude in PowerPoint," Tomas wonders whether that is a separate tool. It is not: Claude in PowerPoint and Claude for PowerPoint are two names for the same product.